**Recognizing a `"connector_request_block"` response**

A Claude API response whose top-level `type` is `"connector_request_block"` carries two other fields. One is `created_at`, a timestamp such as `"2019-12-27T18:11:19.117Z"`. The other is `directory_connector`, which holds six values: `id`, `description`, `directory_url`, `name`, `url`, and its own `type`, set to `"directory_connector"`. This shape is the `BetaConnectorRequestBlock` object, and it is what a 200 from Set Connector Request Block contains. That endpoint blocks a directory connector for a Claude Enterprise organization through the beta Connectors API.